"Back office: Engineering, data, and security" is a chapter of Anthropic's guide "The AI investment firm." It names four main use cases for Claude in that part of an investment firm. The first is running Claude Code under the firm's controls, and the second is building systems for agents as well as people. The third is modernizing legacy systems, and the fourth is working with Claude across the software lifecycle.